A marketing director, Anselm, has signed off on a launch page that Claude published from his team's Slack channel. Colleagues keep leaving suggestions on it, and he wants to know who is able to trigger edits and how to keep further comments from reaching Claude.

Claude Tag draws two lines here. Anyone who can open the page can comment on it. Anyone who can post in the source Slack channel can send a comment to Claude, using **Send to Claude** or an `@claude` mention, and a comment that asks for a change leads Claude to edit the page.

To stop the page's comments from reaching Claude, Anselm asks in the Slack thread, for example:

```text
@Claude stop watching the launch page.
```

Messages in that Slack thread still reach Claude afterwards, whether or not it is watching the page.